**After three progress updates, is my call in some new state, or still just running?**

Still running. On the Claude Messages API, a tool call becomes an async call in exactly one way: its first result, the one in the `user` message right after the call, is a running result, meaning a `tool_result` block with `status: "running"`. From then on the call is running until its final result appears in `messages`.

A progress update is a late result (any result after the first) that also has `status: "running"`, so your three updates each left the call open. The state changes only when you add a `tool_result` block for that call without `status: "running"`. A call whose first result was already final was never an async call.